**Turning off crash reports and analytics in Claude Desktop**

*How do I stop Claude Desktop on 3P from sending telemetry? Completely off, not just reduced.*

You can switch it off entirely. Claude Desktop, including in third-party (3P) mode, sends operational telemetry to Anthropic unless you disable it. That telemetry means crash reports and product analytics, with no prompts or responses in it. Managed configuration can fully disable it. An organization managed from the Enterprise Admin Console for Desktop 3P, the Anthropic-hosted console under **Organization settings** on claude.ai, can disable it from the console instead. Until you use one of these routes, the telemetry stays on.